Code that sends one high token-spending setting to several Claude models has to account for uneven support. From Claude 4.7 onward, both of the top two levels are available. Claude Sonnet 4.6, Claude Opus 4.6 and Claude Mythos Preview offer only the very highest one and lack the level just below it. No other model offers the highest level. In the effort parameter's terms, the level those three have is `max`, and the one they are missing is `xhigh`.